A self-written refusal retry is application code that notices `stop_reason: "refusal"` on a Claude response and resends the declined request to another model. Two circumstances call for it. In the first, the application needs custom logic around the retry. In the second, the model that received the request has no server-side fallback. Claude Haiku 5.5 (`claude-haiku-5-5`) belongs to that second case, so an app built on it writes the retry itself.